**Questions and Answers on Qode's Tracy AI Interviewer Plugin**

*What does the plugin do?*
Tracy AI Interviewer, listed in the Claude marketplace, runs one-to-one AI video and audio interviews. The person who sets one up is the host, and each person interviewed is a participant.

*How does a participant receive the interview?*
Every participant is sent a private link by email. The message comes from tracy@qode.world.

*Will participants know that the interviewer is an AI?*
Yes. A fixed notice saying that the participant is speaking with an AI comes first in every invitation and in every interview. Hosts are unable to take it out.

*Is any use free?*
According to the listing, a user's first 3 interview results cost nothing.

*What does the host get back?*
Whenever the host asks, Tracy reports on each participant. The report shows whether the interview was completed and gives a summary of the answers against the fields, or reporting items, that the host selected.

*Which tools does the plugin include?*
The listing names 14. Five have "interview" in the name: `suggest_interview`, `create_interview`, `update_interview`, `get_interview` and `list_interviews`. Two mention participants: `invite_participants` and `list_participants`. Another two mention an open link: `get_open_link` and `set_open_link`. The remaining five are `get_results`, `list_templates`, `set_host_name`, `get_balance` and `create_top_up_link`.